Code throughput is imperfect and gameable, yet in many ways it points in the right direction, and that makes the return on AI investment easier to judge for engineering. A second consideration is that one project can now be finished sooner by fewer people, which is a reason to have current employees use AI as heavily as they can. Andy Fang, co-founder and CTO of DoorDash, laid out this view when Anthropic's Boris Cherny asked him about ROI on Office Hours.